**Q: I assumed the Ruby SDK got all its Vertex location options at once. My version handles the global endpoint, so it should handle US multi-region too, right?**

Not necessarily, because the Anthropic Ruby SDK added those two Vertex endpoints more than eight months apart. Support for the Vertex global region endpoint came in version 1.2.0 on 2025-07-18. Support for the Vertex US multi-region endpoint came in version 1.28.0 on 2026-04-03. Any release from 1.2.0 through 1.27.0 falls after the global endpoint change and before the US multi-region change. Check your installed version: 1.2.0 is the threshold for the global region endpoint, and 1.28.0 is the threshold for the US multi-region endpoint.